HN points, citations and RT velocity are the measures one Claude Managed Agents template uses to decide whose posts generated the most discussion in a given window. Those people go on their own list, apart from the theme clusters, and the prompt calls that list the "who to follow" delta. The template is Field monitor, and its agent finishes by writing a digest page with a date on it to the team's field-watch database in Notion.